**Questions before reporting a Claude API latency search**

These questions come up when writing up a measured latency search, in which speed changes to a Claude API workload are compared on an eval. A configuration here means one setting of model, effort and thinking. The search reports two results: the fastest eligible configuration at no more than today's cost per task, and the fastest eligible one within the cost limit.

*Two changes each helped alone. Can the report list their stack as a result without running it?*
No. A stack counts only after that exact configuration has been measured.

*The combination uses per-message effort, tuned on one configuration. Can the same levels be reused across the table?*
They have to be reset. Each configuration runs the combination with per-message effort set to the levels that it accepts.

*Both results name the same configuration. Is that an error?*
It is expected whenever the cost limit per task is no higher than today's cost. Everything within the limit then costs no more than the current setup, so both picks come from the same group. The report should state plainly that one configuration is both results.

*Several configurations tied for fastest. Which ones appear?*
The tie rule written down at the start of the search settles the tie, and each result is listed together with its tied set.

*The user gave a latency target. Where does it appear?*
Beside each result, as a statement of whether that result meets the target.

*Does the report make the final call?*
It recommends one result and names what would change the recommendation. The decision belongs to the user, who may select a different configuration.